It is late, Amara is on call, and a proxy is returning junk pages to the machines that run her team's coding sessions. She needs to know whether work in progress is at risk and which graph shows the problem.

Her team runs Claude Code self-hosted environments (public beta on Team and Enterprise plans), where runners poll a queue for cloud sessions to execute. When a work-poll response isn't the expected JSON, the runner rejects it, retries on its failed-poll schedule, and keeps serving its live sessions. It counts each rejection under the `transport` kind of this metric:

```text
claude_code_self_hosted_runner_poll_errors_total
```

The version matters. Before v2.1.246, the runner read such a response as an empty work queue, which could end its live sessions or make it exit. Amara runs `claude --version` to see which behavior her fleet has.